**An error result you didn't send in a Claude Managed Agents session**

Sometimes a client finds an error result for a tool call it hadn't yet answered, and its own later answer has no effect. In Claude Managed Agents sessions created with `async_tools={"type": "enabled"}`, this happens when the server closes the call first. For custom tools the server's error arrives as a `user.custom_tool_result`. One cause is removing the call's tool from the primary thread's agent, which leaves the script running. The other is the end of the script that made the call: the agent can end it, and a `user.interrupt` ends every script on the threads it reaches.